**Q: Can subagents in the Claude Agent SDK keep spawning subagents forever? I'd like only my main agent to delegate.**

Nesting is bounded. The `CLAUDE_CODE_MAX_SUBAGENT_SPAWN_DEPTH` environment variable sets how many layers of subagents can exist below your main agent, and the default is `3`. Claude Code stops a subagent at the bottom layer from using the Agent tool, the tool that spawns subagents.

For your case, set the variable to `"1"` through the `env` option. In Python:

```python
env={"CLAUDE_CODE_MAX_SUBAGENT_SPAWN_DEPTH": "1"}
```

Subagents then can't use the Agent tool to spawn others. In TypeScript, spread `process.env` into `env` too, because that option replaces the subprocess environment. This applies to TypeScript SDK v0.3.219 and Python SDK v0.2.127 and later; upgrade older releases before relying on it.